The MCP connector has a migration step for Claude Opus 5.6: pin your MCP tool lists, a capability that is in beta. A second MCP step is to rename any MCP server that the API rejects. Both apply to Messages API code coming from Claude Opus 5.5, 5, 4.8, 4.7, 4.6, 4.5, 4.1, Claude Sonnet 5.5, or Claude Sonnet 5.